**Pins with a check command and pins without one in mcp-server-dev**

Anthropic's mcp-server-dev plugin, a set of skills for building MCP servers kept in the claude-plugins-official repository, records its version-sensitive claims in `versions.md`. Some claims come with a shell command for re-verification and others are listed only with their location. The two Cloudflare entries show the difference, because both belong to the same reference, `deploy-cloudflare-workers.md` in the `build-mcp-server` skill.

| Claim | Stated in | Command given | Last verified |
|---|---|---|---|
| Template path `cloudflare/ai/demos/remote-mcp-authless` | `deploy-cloudflare-workers.md` | Yes | 2026-03 |
| Cloudflare `agents` SDK and its `McpAgent` API | `deploy-cloudflare-workers.md` | No | 2026-03 |
| Claude Code ≥2.1.76 for elicitation | `elicitation.md`, `build-mcp-server/SKILL.md` | No | 2026-03 |
| CIMD/DCR status in MCP spec 2025-11-25 | `auth.md` | No | 2026-03 |

For the template, `versions.md` offers a test that it still exists:

```bash
gh api repos/cloudflare/ai/contents/demos/remote-mcp-authless/src/index.ts --jq '.sha'
```

A similar one-line check covers another pin, the ext-apps package: `npm view @modelcontextprotocol/ext-apps version` reports its latest version.

The file gives no command for the `agents` SDK entry, nor for the last two rows. One of those says that elicitation, an MCP feature, works from Claude Code version 2.1.76 onward. The other ties the plugin's account of CIMD and DCR, two auth flows, to the MCP spec of 2025-11-25. For those two rows the file points to exact lines instead: `elicitation.md:15`, `build-mcp-server/SKILL.md:43,76` and `auth.md:20,24,41`.